**Q: Someone attaches a CSV in Slack. What are the steps to get those bytes over to a Claude Managed Agents session?**

The Claude Cookbook Slack data analyst bot (Python) does it in two hops. It downloads the attachment from the Slack file's `url_private`, sending the bot token in an `Authorization: Bearer` header. It then re-uploads the content to the Anthropic Files API through the SDK's beta namespace so that the session can mount it:

```python
resp = requests.get(
    slack_file["url_private"],
    headers={"Authorization": f"Bearer {app.client.token}"},
    timeout=30,
)
resp.raise_for_status()
mime = slack_file.get("mimetype", "text/csv")
uploaded = client.beta.files.upload(
    file=(slack_file["name"], io.BytesIO(resp.content), mime)
)
```

Here `app` is the Bolt Slack app and `client` is `Anthropic()`. The `file` argument is a tuple of name, content and MIME type, and the type defaults to `text/csv` when Slack supplies none.